A model auditor receives a buyout workbook with a grid showing how returns move as the purchase price changes. She needs a quick way to tell whether the grid is really connected to the rest of the model.

Anthropic's lbo-model skill, in the model-builder plugin of the financial-services repository, builds that test into its sensitivity tables for LBO (Leveraged Buyout) models. Row and column axis values are set symmetrically around the model's actual assumptions. With a base entry multiple of 10.0x, the skill's example axis is:

```
[8.0x, 9.0x, 10.0x, 11.0x, 12.0x]
```

Since the middle values are the base case, the center cell's IRR (internal rate of return) or MOIC (total proceeds divided by total investment) must equal the model's actual IRR or MOIC output. The skill calls this match "the proof the table is wired correctly," so the auditor compares those two figures.